**Different MCP server settings per operating system**

One `managedMcpServers` entry in Claude Desktop on 3P can carry separate values for Windows, macOS and Linux. They go under `win32`, `darwin` and `linux` inside the entry's `platformOverrides` object. Whatever is specified for a system takes the place of the base value there, while omitted settings fall back to the entry. No merging occurs: an overriding list or map substitutes for the original entirely. Errors are not isolated either, so a mistake under `linux` removes the server on Windows and macOS too.